# Code review: a draft `managed-settings.json` for Claude Code

An administrator submitted this draft of the organization's Claude Code managed settings:

```jsonc
{
  // org policy
  "permissions": {
    "deny": ["Bash(curl *)", "Read(./.env)", "Read(./secrets/**)"]
  },
  "disableBypassPermissionsMode": "disable",
  "allowManagedPermissionRulesOnly": true,
  "strictKnownMarketplaces": [
    { "source": "github", "repo": "acme-corp/approved-plugins" }
  ],
  "sandbox": {
    "enabled": true,
    "allowUnsandboxedCommands": false,
    "network": { "allowedDomains": ["registry.npmjs.org", "github.com"] }
  }
}
```

**Remove the comment.** Claude Code doesn't accept comments in a settings file. Ship valid, comment-free JSON, whether as `managed-settings.json`, through MDM, or through server-managed settings in the claude.ai console.

**Move `disableBypassPermissionsMode`.** The key that removes the bypass-permissions mode from every session belongs inside `permissions`. `allowManagedPermissionRulesOnly` is correct at the top level, where it limits which permission rules from user, project, and local settings apply.

**Don't overstate the deny list.** It denies curl commands and reads of `.env` and the secrets folder on every machine, but `Bash(curl *)` matches commands only as Claude writes them, and the `Read` rules reach only the file tools and the file commands Claude Code recognizes.

**Add `allowManagedDomainsOnly`.** The goal was npm and GitHub only, and this key stops users from adding domains.

**Approved as written.** `strictKnownMarketplaces` makes that repository the only place plugins come from, and `"allowUnsandboxedCommands": false` keeps a blocked command from retrying outside the sandbox.

The two corrected blocks:

```json
{
  "permissions": {
    "deny": ["Bash(curl *)", "Read(./.env)", "Read(./secrets/**)"],
    "disableBypassPermissionsMode": "disable"
  },
  "sandbox": {
    "enabled": true,
    "allowUnsandboxedCommands": false,
    "network": {
      "allowedDomains": ["registry.npmjs.org", "github.com"],
      "allowManagedDomainsOnly": true
    }
  }
}
```